**`user_cost_report.list` and its Python replacement**

`client.beta.organization.analytics.user_cost_report.list(...)` is the Python call for the legacy Claude Enterprise per-user cost report. The beta Usage and Cost Analytics API replaces it with `cost.list`, filtered to user actors; the version below also splits each user's September cost by product. Two field paths move: `row.actor` becomes `row.group.actor`, and `row.amount` becomes `row.cost.amount`. The loop confirms that the actor exists and is a user before reading `user_id`.

```python
import anthropic

client = anthropic.Anthropic()

rows = client.beta.organization.analytics.cost.list(
    starting_at="2026-09-01T00:00:00Z",
    ending_at="2026-10-01T00:00:00Z",
    actor_types=["user_actor"],
    group_by=["actor", "product"],
    limit=100,
)

for row in rows:
    actor = row.group.actor
    if actor is not None and actor.type == "user_actor":
        print(f"{actor.user_id} {row.group.product}: {row.cost.amount}")
```